Amara's PHP backend keeps records of her platform's end users through the Claude API's beta methods. After upgrading she noticed that requests carried no beta value and that the records had fields she hadn't seen.

This was the user profiles change in Anthropic PHP SDK version 1.18.0 (2026-12-07). The beta user profiles resource stopped sending a beta value by default and took the same fields as the generally available resource, plus `policy_attestations`. It kept its enrollment URL method, so her enrollment code still has that call.

The beta resource gained `policy_attestations`, `programs`, `enforcement_status` and `enforcement_actions`, along with eligibility list methods to list, retrieve and download. It also gained a filter on enforcement status when listing, which lets Amara narrow a list of profiles in the request. Reading or writing `policy_attestations` required the beta value `platform-efs-attestation-2026-11-05`.